Priya maintains a security review workflow whose instructions to Claude contain placeholders for the pull request number and the repository name. Upgrading Claude Code Action (anthropics/claude-code-action) from v0.x to v1.0, she finds that the input holding them, `override_prompt`, is deprecated. Her old version looked like this:

```yaml
override_prompt: |
  Analyze PR #$PR_NUMBER in $REPOSITORY
  Changed files: $CHANGED_FILES
  Focus on security vulnerabilities
```

In v1.0 the `prompt` input replaces `override_prompt`, and GitHub context variables such as `${{ github.repository }}` and `${{ github.event.pull_request.number }}` take over from template variables such as `$PR_NUMBER`, `$REPOSITORY` and `$CHANGED_FILES`. Priya rewrites the step:

```yaml
- uses: anthropics/claude-code-action@v1
  with:
    prompt: |
      REPO: ${{ github.repository }}
      PR NUMBER: ${{ github.event.pull_request.number }}

      Analyze this pull request focusing on security vulnerabilities in the changed files.

      Note: The PR branch is already checked out in the current working directory.
```